The `triage-nda` skill in the Legal plugin of Anthropic's knowledge-work-plugins repository classifies incoming non-disclosure agreements as GREEN, YELLOW or RED. It tells Claude always to note that the triage is a screening tool and that counsel should review any items the user is uncertain about. The instruction carries no condition, so it applies whichever of the three classifications the NDA receives.